**I'd like to chart how often people send the Claude Meetings assistant to a call from their app compared with it joining from their calendar. Is that distinction in the data?**

It is, in the `start_path` field of the `meeting_assistant_started` activity, which the Compliance API returns from GET `/v1/compliance/activities`. That field says how the Claude Meetings assistant was asked to join. A value of `session` means the request was sent from the member's own app, and `scheduled` means the assistant joined from the member's calendar. A third value, `unspecified`, is possible too, so give it its own bucket. One caution for your chart: `session` only says the request came from the app, and the app can send some starts by itself.